**Getting a Manual or Custom schedule for a local task**

Someone who wants a cron schedule or an on-demand task in Claude Code Desktop may find only Hourly, Daily, Weekdays and Weekly on offer while creating it. That shorter list is what the **Trigger** card shows once **Only on this computer** is enabled under **Advanced settings** in the **New scheduled task** dialog. The fix is to create the task first and then change its schedule. All six options, **Manual** and **Custom** included, are in two places: the full-page creation form and the task's **Edit** form.